**Q: I've worked with link shorteners for years and mostly care about traffic numbers. What are the exact names of the tools that Claude gets for click data through Linkly?**

The Linkly connector for Claude has four tools for clicks and analytics: `get_analytics`, `get_analytics_by`, `get_clicks` and `export_clicks`. Two of the names refer to analytics, and two refer to clicks. Linkly is a link-management and analytics platform, and the click analytics available through its connector cover time-series data, breakdowns by country, device and referrer, and raw exports. Claude reads this data within the Linkly workspace that the user has authenticated to.